**Q: Our office network is changing. One script updates the Claude Enterprise IP allowlist and a dashboard only displays it. Which scopes go on each key?**

Give the dashboard's Enterprise Admin API key `read:ip_allowlist`, which reads your organization's IP allowlist and nothing more. The update script needs `write:ip_allowlist`, which lets it replace the allowlist and also read it. That means the script can fetch the current list before replacing it without holding the read scope as well. This is an exception: the other write and delete scopes on an Enterprise Admin API key don't cover read endpoints. Keep in mind that the Admin API's IP allowlist endpoints are in beta.